"Helpful assistant for our company" is all that a drone manufacturer's chatbot has been told about its job. When staff paste in a planning document, they get a polite recap, though they wanted findings that someone could act on.

Defining Claude's role in a system prompt on Claude Platform can include spelling out its duties. Anthropic's AcmeBot example, a role prompt for an enterprise chatbot, lists two concrete ones under "Your role:":

```text
    - Analyze technical documents (TDDs, PRDs, RFCs)
    - Provide actionable insights for engineering, product, and ops teams
```

The first line says what material Claude works on and names three kinds of technical document. The second says what Claude delivers and for whom: actionable insights, aimed at engineering, product and ops teams. The drone company's developer writes the same pair of lines, listing the documents that staff actually paste in and the teams that read the answers.